**Q: I assumed MCP extensions get a lighter review than core features, and that one approval makes an extension stable. True?**

Both assumptions are wrong. In the Model Context Protocol (MCP) project, a protocol extension is proposed through an Extensions Track SEP (Specification Enhancement Proposal), and that SEP gets the same review and acceptance as a Standards Track SEP, the type used for new protocol features. Approval also comes in two steps. When an Extensions Track SEP is accepted, the extension moves to Beta. Reaching Stable takes a second Extensions Track SEP, so plan on two proposals if you want to take an extension all the way to Stable.